Thousands of recipe submissions arrive at a cooking website every week. Its pipeline sends each one to Claude with a single request to clean up the ingredient list, assign a cuisine and write a short blurb. On a handful of test recipes the output looked fine. At full volume, the editors keep finding entries that don't match the others.

Prompt chaining addresses this symptom on Claude Platform. Chaining means dividing a complex task into smaller subtasks and giving each its own prompt. Because each prompt then handles only one subtask, inconsistency errors are reduced across scaled workflows, which is where this team is seeing trouble.

The fix is to replace the combined request with three prompts: one that cleans up ingredients, one that assigns the cuisine, and one that writes the blurb. Every submission passes through the same three narrow prompts.